**Evaluations measure a Skill; the developer supplies the harness**

Evaluations are what an author relies on to measure the effectiveness of an Agent Skill, the instruction package built around `SKILL.md`. They count as the source of truth on that question. One limitation applies at present: there is no built-in way to run them. A developer who wants to execute evaluation scenarios can create their own evaluation system for the purpose.